Inside a packing-list app for travelers, the weather function has produced its reading, and the developer's first attempt sends it as ordinary chat text: "The tool said 15 degrees." Nothing in that text ties the value to the call that requested it. The Claude Messages API uses a `tool_result` content block to return the output of a client tool, which is a function run by the application. The block goes in a message with the role `user`:

```json
{
  "role": "user",
  "content": [
    {
      "type": "tool_result",
      "tool_use_id": "toolu_01A09q90qw90lq917835lq9",
      "content": "15 degrees"
    }
  ]
}
```

The `tool_use_id` is copied from the `id` of the `tool_use` block in which Claude made the call, and `content` carries the output. This message follows an `assistant` message holding the earlier response's `content` unchanged. If that response had several `tool_use` blocks, the `user` message includes a `tool_result` for each.